Once `session.status_run_started` wakes a webhook-triggered self-hosted worker for Claude Managed Agents (beta), the handler has to work through whatever is queued for its environment. The example Python handler does that in one asynchronous loop, receiving each claimed item as `work` and sending it on to `handle_item()`:

```python
async def run_queued_work() -> None:
    async for work in client.beta.environments.work.poller(
        environment_id=environment_id,
        environment_key=environment_key,
        block_ms=None,
        reclaim_older_than_ms=2000,
        drain=True,
        auto_stop=False,
    ):
        ...
```

With `client` an `anthropic.AsyncAnthropic` instance, the loop's source of items is the `poller()` method under `client.beta.environments.work`.